**Open incognito chats after the feature is withdrawn**

Withdrawing incognito chats in Claude Desktop on third-party platforms (3P) affects only future ones. A user in the middle of such a chat can carry on with it, and the change doesn't save the conversation: the app goes on to delete it as before, with no way to recover it. What users lose is the ability to begin another. This is the result of switching off `incognitoChatsEnabled`, the key available in version 20.10192.0 or later, after it had been `true`.